**Helm installed the stack, so Helm owns every pod, and my teardown script for self-hosted Claude Managed Agents is two `helm uninstall` lines. Anything missing?**

The sandboxes are missing. The dispatcher, which gives each session its own sandbox pod, creates those sandboxes, and `helm uninstall` doesn't stop them. They're left behind without network access. Your script should stop the dispatcher and delete the sandboxes before it uninstalls either chart:

```bash
kubectl -n cma scale deployment/cma-dispatcher --replicas=0
kubectl -n cma delete sandboxwarmpools --all
kubectl -n cma delete sandboxclaims --all
```

On Google Kubernetes Engine (GKE), one more command is needed:

```bash
kubectl -n cma delete sandboxes --all
```

Wait for the sandboxes, their pods, and their volumes to disappear before the script reaches `helm uninstall`. Copy out any session files first, because every session loses them.